**Exports and file copying in Claude Science over SSH**

Claude Science over SSH includes three ways of getting work in and out of a connected machine, all of which need Claude desktop app version 19.9903 or later. Claude can export an analysis. It can copy files between the machine and the chat. It can also copy large files from the machine into a folder that you've added from your own computer.